# Reading failures from `--server-card` in the MCP Inspector CLI

When the MCP Inspector CLI connects from a Server Card, the JSON description of a remote MCP server, the exit code shows which stage went wrong.

| Exit | Code | Cause |
| - | - | - |
| `1` | `usage` | Neither the URL nor its `/server-card` location has a card. The error lists the URLs tried. |
| `4` | `server_card_unavailable` | A network error, a server error, or no answer within `--connect-timeout`. |
| `12` | `fetch_refused` | The destination guard refused the address. |

Exit `1` has other causes too, so read the message before acting:

- **An input problem.** A required input was not given, and the error names each missing one with the flag that supplies it. A value that isn't among the card's `choices`, or a `--card-var` that the remote doesn't declare, fails likewise. If you see `********` in such an error, the card declared that value secret. The same mask applies in the error envelope of later failures, even for a secret placed in the URL path.
- **A transport the card lacks.** `--transport http` and `--transport sse` each choose the first remote of their type, and the run exits `1` when there is none. Leaving `--transport` off uses the card's first remote.

Check the rest of the command line as well. Because the card supplies the target, `--server-card` can't be used with `--server-url` or a positional target. Nor can it go with `--server`, `--config` or `--catalog`, or with `servers/*` and `server-card/check`, which never open a connection.